Thirty seconds after a photo book app told Claude that a layout was finished, the layout worker emitted one more line about clearing temporary files. The developer wants to know whether to forward it, and whether the finished exchange can now be pruned from the history.

The app uses async tools on the Claude API: the layout call got a running result first and a final late result afterward. That final result closed the call. The application sends nothing further for it and drops the extra line.

Pruning has a condition. After a call has ended, the call and its first result must remain in `messages` for as long as `messages` contain a later result of that call. So if the "layout finished" result stays in the history, Claude's original `tool_use` block and the first running result stay with it.